**We have a lot of staff and I'm nervous about pushing Claude into everyone's Excel at once. Can I try the Claude for Government add-in on a few people first?**

Yes. After you upload the manifest file for Claude for Microsoft 365 from **Settings > Add-ins** in the Microsoft 365 admin center, the **Configure add-in** page asks who gets it. The choices are **Everyone**, **Specific users/groups**, and **Just me**. Picking **Just me** or a small group first lets you confirm that the add-in works on a representative device before a wider rollout. Microsoft's guide "Manage add-ins in the Microsoft 365 admin center" covers changing who has the add-in later. In Claude for Government, Claude for Microsoft 365 is in early access.